# Why a cloud identity entry needs a short host list

The self-hosted Agent Proxy for Claude Code keeps a secrets file whose entries each name their `allowed_hosts`, the hosts that the entry's credential may be used with. Some entries use the proxy's own AWS or Google Cloud identity. These are written with an `identity` value such as `identity: aws_credentials` or `identity: gcp_access_token`.

A call that goes through one of those two kinds of entry runs as the proxy's cloud identity. A session could use that access to read the proxy's cloud secrets, or to obtain cloud credentials that work outside the proxy. For this reason, five kinds of host stay out of the entry's `allowed_hosts`:

1. Secret and key stores
2. Identity services
3. AWS CloudFormation
4. Services that run commands as the caller
5. Shared hosts

The first kind includes AWS Secrets Manager, AWS Systems Manager, and AWS KMS, along with Google Cloud Secret Manager, Parameter Manager, and Cloud KMS. Examples of the second kind are STS and IAM.

The proxy also has an environment variable, `SELF_HOSTED_AGENT_PROXY_BLOCK_DANGEROUS_CLOUD_CALLS`, that adds best-effort blocks on calls that can expose secrets, cloud credentials, or the proxy's machine. Its `secrets` type covers services such as Secrets Manager and Cloud KMS, and its `credentials` type covers services such as STS and IAM. That overlap doesn't relax the rule. All five kinds of host are excluded whether the variable is set or empty, so an operator who has turned on `secrets,credentials` still leaves KMS, STS, IAM, and CloudFormation out of the entry.